**Q: Does the Zoom Video SDK for Linux support subsessions, and what are the classes called?**

It does. The Linux API reference in the Zoom plugin (anthropics/knowledge-work-plugins) spreads the subsession classes across two categories. `IZoomVideoSDKSubSessionHelper`, the subsession helper, and `IZoomVideoSDKSubSessionManager`, the subsession manager, appear under "Helpers".

Four more appear under "Subsessions": `ISubSessionKit` is the subsession kit, `ISubSessionUser` is the subsession user, `ISubSessionUserHelpRequestHandler` is the help request handler, and `IZoomVideoSDKSubSessionParticipant` is the subsession participant. The first three of those four use the shorter `ISubSession` prefix.